**Q: Beyond the license analysis itself, what must be in place on an oss-review memo before Claude delivers it?**

Three checklist items in the ip-legal oss-review skill, in Anthropic's claude-for-legal repository, concern the memo itself.

1. Source tags are applied to citations, and no `verify` tags have been stripped. A source tag shows where a citation came from, such as `[OSI]`, `[SPDX]` or `[user provided]`. Tags like `[web search — verify]` and `[model knowledge — verify]` mark citations with higher fabrication risk.
2. The approver is named per the practice profile, the plugin's CLAUDE.md file written by the cold-start interview.
3. The output is marked with the work-product header, which is taken from `## Outputs` in that file and differs by user role.